**Briefing: Stairwell and Claude**

*Who.* Stairwell is a small cybersecurity company located in North America and a customer of the Claude Platform. Anthropic's case study of the company describes it using Claude to analyze and summarize complex security data. The work helps protect companies from sophisticated cybersecurity threats and lets them know if, when, and where malware (malicious software) has ever been on their systems.

*Reported results.* The case study, which does not name a specific Claude model version, lists three things that Stairwell does with Claude:

- It processes security data of 40,000+ characters.
- It analyzes complex security data with minimal prompt engineering, meaning little work spent crafting instructions for the model.
- It converts technical security findings into clear, actionable insights for teams of all experience levels.

*Reasons for the choice.* Two advantages led Stairwell to select Claude: the ability to process massive amounts of security data, and a natural ability to understand complex technical information without extensive guidance.

*Division of labor.* Core malware detection is handled by Maleval, Stairwell's proprietary system. Claude's role is to enhance the platform's ability to process and explain threats. It analyzes programs and files collected from customer systems and helps identify potentially malicious software that traditional security tools might miss.

*Outlook.* Ben Smith, Stairwell's VP of Engineering, offered this forecast: "The number of attacks is only going to go up and our defenses have to get faster, automated, and better." At the time of the case study, Stairwell planned to expand Claude's capabilities across its platform, aiming to make advanced threat detection accessible to all security professionals rather than only to seasoned experts.